**Q: Am I right that reg-feed-watcher only adds proposed rules to the comment tracker if I've turned comment tracking on?**

That's right. In Anthropic's claude-for-legal regulatory-legal plugin, the reg-feed-watcher skill handles every NPRM (proposed rule) classified at any tier above "skip" by extracting its comment deadline, which the Federal Register API returns as structured data, and including that deadline in the output entry. The tracker step is conditional. If comment tracking is enabled in `~/.claude/plugins/config/claude-for-legal/regulatory-legal/CLAUDE.md`, the skill also appends the NPRM to `comment-tracker.yaml` in the same directory. The new entry gets the status "undecided" and the default comment decision owner named in that CLAUDE.md.